A design-systems lead has collected a reviewer agent, a terse reply style, a release audit script, and a color theme in one loose folder. She wants Claude Code to pick them all up from a single plugin.

Each of these component types has a default directory under the plugin root, which Claude Code uses when the `plugin.json` manifest doesn't point elsewhere. Agent Markdown files go in `agents/`, output style Markdown files in `output-styles/`, workflow `.js` files in `workflows/`, and theme JSON files in `themes/`:

```text
design-tools/
├── agents/
│   └── reviewer.md
├── output-styles/
│   └── terse.md
├── workflows/
│   └── release-audit.js
└── themes/
    └── dracula.json
```

She should take care if she sorts agents into nested folders for tidiness, because subfolders under `agents/` are part of the agent name.